Keeping one client company running while another is restricted or banned is possible on Claude Platform if Anthropic can tell the two companies' requests apart. The action caused by the first company's Claude API requests can then apply to that company's record instead of the organization that serves both, and when it is applied to that record, the second company sees no effect. The record is a user profile: the platform creates one per company and sends its ID on that company's requests.